**Inside `run_tool`: branches, arguments and the unknown-name fallback**

`run_tool` is developer-written Python that executes tools for a hand-written Claude agent. The loop calls it as `run_tool(block.name, block.input)` for a `tool_use` block. It has one `if name == ...` branch per tool, reads arguments such as `tool_input["title"]`, and returns an error dict for a name it doesn't recognize.

```python
def run_tool(name, tool_input):
    if name == "create_calendar_event":
        return {"event_id": "evt_123", "status": "created", "title": tool_input["title"]}
    if name == "list_calendar_events":
        return {"events": [{"title": "Existing meeting", "start": "14:00", "end": "15:00"}]}
    return {"error": f"Unknown tool: {name}"}
```